A language-learning app marks one-line translations right or wrong. Its developer copied an older request that skipped reasoning with `"disabled"`, pointed it at Claude Sonnet 5.5, and got a 400 error.

Claude Sonnet 5.5 turns off up-front thinking with a different value. On the Messages API it takes `thinking.type` `between_tools`, and only at `high` effort or lower. In Python:

```python
client = anthropic.Anthropic()

response = client.messages.create(
    model="claude-sonnet-5-5",
    max_tokens=1024,
    thinking={"type": "between_tools"},
    messages=[{
        "role": "user",
        "content": "Is 'good night' a correct translation of 'buenas noches'? Reply yes or no.",
    }],
)
```

This request has no tools, so it returns only text. More generally, `between_tools` stops Claude Sonnet 5.5 from thinking up front, while progress updates still arrive as thinking blocks.